**Waiting a full minute for each dashboard test**

Luis is building a usage dashboard for Claude Code. Events show up within seconds, but he stares at an unchanged graph for about a minute after each tweak and wonders whether something is broken.

The delay comes from the export intervals in Claude Code's OpenTelemetry setup, which are set in milliseconds and differ by signal. `OTEL_METRIC_EXPORT_INTERVAL` defaults to 60000, so metrics go out every 60 seconds. `OTEL_LOGS_EXPORT_INTERVAL` defaults to 5000, so logs and events go out every 5 seconds. Luis can shorten both while he debugs:

```bash
export CLAUDE_CODE_ENABLE_TELEMETRY=1
export OTEL_METRIC_EXPORT_INTERVAL=5000
export OTEL_LOGS_EXPORT_INTERVAL=1000
claude
```

The value `5000` means five seconds and `1000` means one second. Reduced intervals are meant for debugging, so Luis should reset them before production use.